Counting tools gave a tabletop game companion app false confidence. It has only 18, far fewer than the maximum, but each one describes characters with nested inventories, many optional fields and values that may be one of several types. The Claude API still rejects the request as too complex.

The app marks its tools `strict: true`, which puts them under the rules for structured outputs. The explicit limit there is 256 strict tools per request (some limits differ on Claude 5.5 and earlier models). Separate internal limits govern the size of the schemas once the API has compiled them, and a request that satisfies the explicit limit can still go over these.

Optional parameters, union types, nested objects and the tool count interact, and together they can produce a compiled result disproportionately large for the schemas sent. The remedy is to reduce the schemas' complexity.